**Is a skill's description just a label for humans?**

*I assumed Claude Code finds an Agent Skill by its name, so I typed three words into the description and moved on. Does it matter?*

It matters more than any other field. Claude does its matching on the `description` in the SKILL.md frontmatter, the YAML block at the top of the file: that text is how it decides whether a skill is relevant to what you asked for. The `name` field identifies the skill, while `description` tells Claude when to use it.

The field is required, and you have up to 1,024 characters to work with. Use enough of that space to make clear which requests the skill is for.